Python code that manages Claude Enterprise groups works at two levels: the group record and the people in it. Fetching, creating, renaming or deleting a group uses `retrieve`, `create`, `update` or `delete`. Viewing, adding or removing people uses `list`, `add` or `remove` one level deeper. In the Anthropic Python SDK the first set hangs off `client.beta.organization.rbac_groups` and the second off `client.beta.organization.rbac_groups.members`. Both paths include `beta`, unlike invites, which use `client.organization.invites`.

```python
client = anthropic.Anthropic()

group = client.beta.organization.rbac_groups.retrieve(
    "rbac_group_01UvWxYzAbCdEfGhIjKlMn"
)
print(group.name)
```